**Q: Can Claude Cowork produce a fresh customer feedback brief on its own before roadmap reviews, without me kicking it off?**

Use a scheduled task. You can create one by asking Claude to set it up or by opening Scheduled in the sidebar. An example request:

```
Set up a scheduled task for every Friday at 4pm: run /synthesize-research against Product/voc-<current-quarter> plus the live Slack and Zendesk sources, and write the brief to that folder as voc-brief-<date>.md.
```

Here `/synthesize-research` is the Product Management plugin's research synthesis skill, which you can customize. It runs against the quarter's Voice of Customer folder and writes the brief back there.